To keep an overnight job alive, a developer at a genealogy site wrote a background thread that watches the pod's token file and rebuilds the Claude client whenever the file changes. The job transcribes old ship manifests on a kubeadm cluster, and the thread has become its flakiest part.

The thread can go. Under Workload Identity Federation (WIF), the pod's projected Kubernetes token is exchanged for an Anthropic access token, and the Anthropic SDK renews that access token automatically. It opens the file named by `ANTHROPIC_IDENTITY_TOKEN_FILE` again for every exchange. Kubernetes does its share too: the `serviceAccountToken` projection rotates the file's JWT before `expirationSeconds` elapses, so the SDK finds the rotated token on disk.

This depends on the pod's environment being set: `ANTHROPIC_IDENTITY_TOKEN_FILE`, `ANTHROPIC_FEDERATION_RULE_ID`, `ANTHROPIC_ORGANIZATION_ID`, `ANTHROPIC_SERVICE_ACCOUNT_ID` and `ANTHROPIC_WORKSPACE_ID`. In Python, the job then just builds `client = anthropic.Anthropic()`.